**VoiceOver and the Claude Code extension: does the reply still get interrupted?**

*I use VoiceOver. Claude's final answer kept getting cut short by "Ready for your input." and I gave up on the VS Code extension. Fixed?*

Yes. Claude Code 2.1.336, released December 3, 2026, improved screen reader support in the VS Code extension, and your problem was one of two items. After that release, the "Ready for your input." announcement no longer cuts off Claude's last reply in VoiceOver.

The other item concerned agents: the extension's new look stopped saying an agent's state twice. That second improvement was specific to the new look. If you left the extension because of the interrupted replies, try it again on 2.1.336 or a later version.